**Configuration review: DNS records for a Claude connector hostname**

A teammate proposes these records for an MCP server that will be added as a claude.ai connector. The note on the change reads, "Verified with Claude Code and `curl` from the office."

```text
; internal view
mcp.example.com.   A      10.0.4.12

; public view
mcp.example.com.   AAAA   <public IPv6 address>
```

**Comment 1: the test doesn't represent claude.ai.** The Claude Code CLI and `curl` connect from your machine, so in the office they got the internal answer. claude.ai connects from Anthropic's servers. This setup is split-horizon DNS, in which one hostname resolves differently inside and outside a network, and it is a common reason for a server to work locally and fail on claude.ai.

**Comment 2: the public view lacks an `A` record.** claude.ai connectors use IPv4 only. A hostname that publishes just `AAAA` records can't be reached, so the public view needs an `A` record.

**Comment 3: don't copy `10.0.4.12` into the public view.** That address falls in `10.0.0.0/8`, a private range. Connectors run on Anthropic's infrastructure and travel over the public internet, and Claude resolves and validates the hostname before any request. One address that isn't globally routable makes Claude reject the connection. Adding a public address beside the private one doesn't help, because every returned address must pass.

**Comment 4: expect silence in the logs.** With a non-routable answer, no HTTP request leaves Anthropic's network. Claude reports "Couldn't reach the MCP server," and the server's access logs stay empty.

**Requested change.** Publish a globally routable IPv4 address as the public `A` record.